Before adding anything to the shared workstation in a university robotics lab, Henrik has to answer three questions from the lab manager: what runtime it needs, what packages it pulls in, and how it is licensed. The item in question is a Claude Code add-on that warns about or blocks unwanted actions.

That add-on is the hookify plugin from Anthropic's claude-plugins-official repository, and its README answers all three. Hookify requires Python 3.7+. It has no external dependencies, because it uses only the Python standard library, so there are no third-party packages to add for it. It is released under the MIT License.

Henrik's one practical step is to confirm that the workstation has Python 3 at version 3.7 or later:

```bash
python3 --version
```

If the reported version meets that requirement, the machine has the runtime that hookify needs.